**Drafting our 2027 roadmap. Half our services still call Claude Fable 5.1 and the rest use other Claude models. Do I have to hunt through each model's page to learn what Anthropic has committed to on retirement?**

No. The "Model deprecations" page in the Claude Platform docs gathers lifecycle status and retirement commitments for every Claude model, so one visit covers your whole fleet: https://platform.claude.com/docs/en/about-claude/model-deprecations.

Claude Fable 5.1 is among the models it covers. Its status is "Active (legacy)": you can still call it, but Claude Fable 5.2 is the current Fable model, and Anthropic suggests that you consider migrating. It was released September 1, 2026, and its retirement will come no sooner than September 1, 2027. That date is the earliest possible retirement, not a scheduled shutdown.